`send_to_agent` sends a follow-up message to a subagent, an agent that received a delegated task in a Claude Managed Agents (beta) session. It can't deliver to the advisor, the model that the primary thread consults for guidance, because the advisor is not a subagent. The agent's `list_agents` tool doesn't show the advisor either, for the same reason. Each consultation runs in a platform-spawned thread named `anthropic.advisor`, and the platform composes its input. Advisor models aren't offered on Amazon Bedrock.